# Two deploy jobs that shouldn't run side by side

To shorten downtime, the platform engineer for an airline crew-rostering tool set up her pipeline to launch both Helm upgrades of self-hosted Claude Managed Agents at the same moment. On Kubernetes, they belong in sequence.

The server chart goes first. Its new release migrates the database and then starts the server:

```bash
helm upgrade cma-server kubernetes/server/chart --namespace cma-server -f cma-server-values.yaml --wait
```

Only after that command succeeds comes the sandbox chart, which starts the dispatcher again. The dispatcher is the component that manages sandboxes. Run it once per environment:

```bash
helm upgrade cma kubernetes/chart --namespace cma -f cma-values.yaml --wait
```

Clusters on GKE 1.36.3-gke.1767000 or later with sandboxes on the `v1alpha1` API follow steps specific to their GKE version for this second part. Finally, anyone who reaches the server through `kubectl port-forward` has to restart that command.